Engineering, data, and security form a single back-office seat in Anthropic's guide "The AI investment firm". The guide's operating model lists four kinds of work that Claude takes on there: migrations, tests, code review and alert triage. Architecture stays with the team, and so does the decision about what ships.